`ant auth status` is the command for checking which credential the `ant` CLI uses to call the Claude API. It is the second of two steps when you stop using an API key. First, unset the `ANTHROPIC_API_KEY` environment variable in every place your code runs. After that, check the CLI's current credential:

```bash
ant auth status
```